To set `SystemDrive`, `ALLUSERSPROFILE`, or one of the `CommonProgramFiles` variables for Claude Code on Windows, use user or managed settings. Putting them in project settings or local settings stopped working in Claude Code 2.1.285. The change is specific to Windows, and it applies to the `env` entry of project and local settings.